The second-model check is an item in the final `/claude-api hillclimb` report that applies if the improved artifact, such as a prompt in a Claude-powered app, will serve more than one model. It consists of re-running the winning version once on the other model or models before recommending it, then reporting numbers per model. The check exists because failures are model-dependent, and a win measured on one model does not transfer by default.